**Google sign-in scopes in Claude Desktop on 3P: what's the default, and can I change it?**

The default uses claude.api, or cloud-platform on Vertex AI. To override it, set `inferenceVertexOAuthScopes` ("Google OAuth scopes"), a string key available since 1.2581.0. List several scopes in one string, separated by spaces.

Check your SSH usage before widening them. With Claude Models on Google Cloud, Code sessions over SSH use the app's Google sign-in only under the default scopes. With wider scopes, or on Vertex AI, the token stays on the local computer, and each user runs `gcloud auth application-default login --no-launch-browser` on each Linux or macOS host.